**The `speed` parameter**

`speed` sets the inference speed mode for a request in the beta Messages API. It is optional and takes `"standard"` or `"fast"`. The `"fast"` value enables high output-tokens-per-second inference, known as fast mode. Some models require the `fast-mode-2026-02-01` beta header, sent in `anthropic-beta`, when `speed` is `"fast"`.

```
anthropic-beta: fast-mode-2026-02-01
```

```json
"speed": "fast"
```